Zoom OAuth errors 4733 and 4734 both concern the authorization code. According to the zoom-oauth skill in the partner-built Zoom plugin (anthropics/knowledge-work-plugins), 4733 has the message "Code is expired": authorization codes expire in 5 minutes, and the solution is to restart the flow. Error 4734 has the message "Invalid authorization code", and the solution is to regenerate the code.